schedule-bulk-edit is a skill included in Bulk Edit Listings for Etsy, a Claude marketplace plugin. It schedules price, tag or attribute changes for many Etsy listings so that they go live at a chosen day and time. The same skill can show what is planned and cancel it. It is meant for a seller who wants a bulk change to happen later or overnight.